# Troubleshooting: unexpected values in List Plugin Marketplaces results

These entries cover parsing problems with `GET /v1/organizations/plugin_marketplaces`, the Claude API endpoint that lists the marketplaces Plugins live in. It is part of the Plugins API, available only to Claude Enterprise organizations, and not to Claude Platform (Claude Console) organizations or those with HIPAA readiness enabled.

**A date parser fails on `last_sync_ended_at`.** The field is an RFC 3339 date-time string like `2026-03-14T09:26:53.589793Z`, the same format as `created_at`, but it can also be null. Null means the marketplace is not synchronized from a Git repository, as with a `manual` marketplace whose Plugins are uploaded. Check for null before parsing.

**`last_sync_read_sha` is empty.** This field normally holds a Git commit SHA, for example `9fceb02d0ae598e95dc970b74767f19372d61af8`. It is null for a marketplace with no repository synchronization, and it also stays null until a synchronization attempt has first read the repository.

**The commit did not change after a failed sync.** An attempt that ends with `sync_status` of `failed_auth` or `failed_transient` leaves `last_sync_read_sha` as it was.

**Members' personal marketplaces appear among the organization's.** An unfiltered list includes both kinds. Look inside the `owner` object to tell them apart, because a marketplace owned by the organization shows:

```json
"owner": {
  "type": "organization"
}
```

**An ID check expects a UUID.** Marketplace IDs are strings with the prefix `marketplace_`, such as `marketplace_01HxQ3v9KpZ2mTn8RwLc4Ys7`. Validate against that prefix instead.